**Allowed link URIs for directory connectors**

Allowed link URIs are a list of link targets that an author can provide when submitting a connector that opens external links to Claude's Connectors Directory. With the list in place, users aren't prompted to confirm each link to a declared destination. The list is optional, and without it users see a confirmation prompt whenever the connector opens a web link. Every entry must be owned by the submitting organization, and entries it doesn't own are removed during review.